**What is the official MCP Registry, and who is it for?**

*I keep seeing "the MCP Registry" mentioned when people talk about finding Model Context Protocol servers. Is it a product, a website, a spec? I'm new to all this.*

It is an open catalog, with an API, that lists publicly available MCP (Model Context Protocol) servers. The MCP Registry Working Group builds and maintains it. Three audiences are meant to use it: MCP clients, sub-registries (other catalogs that further distribute server metadata), and end users. The working group's stated aim is that each of them can discover servers, evaluate them, and install them with confidence. The catalog holds metadata about servers, so the server code and binaries are not hosted there.